Nobody on an online banking demo team wants to sit through all 228 tests before hearing that login is broken. Their build assistant, however, tells Claude nothing between starting the suite and finishing it.

Async tool calls on the Claude API allow output in between. A late result, one sent after the call's first result, can itself have the status `running`, so the application can pass along findings while the suite continues:

```json
{
  "type": "tool_result",
  "tool_use_id": "toolu_01",
  "content": "Job 12: 120 of 228 tests done so far. FAILED test_login",
  "status": "running"
}
```

Sending one of these per test would be expensive, because every update costs a request and a response from Claude. The assistant should gather whatever the test runner emits between requests and deliver it in a single block.